**`anthropic-beta: agent-memory-2026-07-22`**

`agent-memory-2026-07-22` is the `anthropic-beta` value sent in example requests that archive a memory store, the Claude API's named container for agent memories. It is paired with `anthropic-version: 2026-10-21`. The same pair appears in the examples for api.anthropic.com, Claude Platform on AWS and Google Cloud (Anthropic managed). The endpoint in question is `POST /v1/memory_stores/{memory_store_id}/archive`, and its effect can't be undone.

```bash
-H 'anthropic-version: 2026-10-21' \
-H 'anthropic-beta: agent-memory-2026-07-22'
```